AWS SigV4 is the request-signing scheme that Claude Platform on AWS uses, and its service name there is `aws-external-anthropic`. Claude Platform on AWS gives Anthropic-operated access to the Claude API with AWS IAM access control and AWS Marketplace billing. The service name is also the first label of the endpoint hostname, `https://aws-external-anthropic.{region}.api.aws/v1/...`, so the signature and the URL use an identical string.